Diego has inherited a Model Context Protocol (MCP) client for a print shop's order system. In a traffic capture he finds messages from the server that have no `id`, expect no reply and contain diagnostic details, and he wants to know what type to parse them as.

In MCP, these are instances of `LoggingMessageNotification`, the JSON-RPC notification that carries a log message from server to client. It is recognized by the method `notifications/message`. It includes `jsonrpc: "2.0"` and a required `params` object of type `LoggingMessageNotificationParams`:

```typescript
interface LoggingMessageNotification {
  jsonrpc: "2.0";
  method: "notifications/message";
  params: LoggingMessageNotificationParams;
}
```

Diego can match on the method string and treat `params` as always present. He should also note in his code that this notification is deprecated as of MCP protocol version 2026-07-28, though it stays in the specification for at least twelve months.